A backend developer named Tomás opens his Claude Code prompt in an external editor with `Ctrl+G` and sees Claude's last answer at the top. Worried that it will be sent back as part of his message, he deletes those lines by hand every time.

That cleanup is unnecessary. The lines appear because the global config key `externalEditorContext` is `true` in his `~/.claude.json`, and Claude Code strips those `#` comment lines when he saves. Only the text below the marker line is sent as the prompt:

```text
# ─── Claude's last response (for reference; removed on save) ───
# I added the retry loop to fetchUser in src/api.ts and a test
# for the timeout case. Want me to wire the same retry into
# fetchOrders?
# ─── Write your reply below this line ──────────────────────────

Yes, and cap it at three attempts.
```

Here Claude receives only "Yes, and cap it at three attempts." Tomás should write his reply under the marker and leave the comments alone.